**Where schema-following responses can be requested**

A developer who needs Claude to return JSON matching a schema can use any model, provided the call goes through the Messages API (`/v1/messages`). On AWS the choices are Claude Platform on AWS, Amazon Bedrock, and Amazon Bedrock (bedrock-runtime). Claude Models on Google Cloud qualifies in both its Google managed and Anthropic managed forms, and Microsoft Foundry and the Claude API qualify too. The feature is called structured outputs, and Managed Agents doesn't offer it.